An advisor whose only connected system is the firm that holds client assets wants to know how far a review can get on that data. According to the portfolio-rebalance-review skill in Anthropic's Claude for Financial Advisors plugin, a custodian such as Schwab covers account registrations, holdings, cost basis and tax lots, and recent flows. It doesn't cover performance, benchmarks or model/target allocations. There is one more limit within recent flows: a custodian reports distributions but not RMD (required minimum distribution) status. The skill says that RMD status comes from the advisor or a manual source. With Schwab alone, the advisor can expect holdings and tax lots but should be ready to supply a retired client's RMD status personally.